"Which SDK option turns this on?" a backend engineer asks. Her company sells a code-review bot, and its new top plan lists zero data retention (ZDR) for the software teams that buy it. The bot calls Claude Platform on AWS today, and a second deployment on Claude Models on Google Cloud (Anthropic managed) is planned.

On both platforms, the step is an agreement: the company accepts the **Platform Zero Data Retention terms** in the Verification Portal. Instructions for opening the portal are given per platform, so she follows the ones for Claude Platform on AWS now and the ones for the Anthropic-managed Google Cloud platform later. A company that offers ZDR to end customers should also plan how to separate traffic with its Anthropic account team before it links anything.